Designer Noor is mocking up how an MCP host app should show a code migration that runs for an hour. She has drafted a sidebar list, a small status badge and a plain chat message, and she wonders which one the protocol requires. Under SEP-1686 (Tasks), the Model Context Protocol proposal created 2025-10-20, none of them is required. A task is a durable state machine that tracks a wrapped request, and the protocol mandates no specific user interaction model for it. Implementations may expose tasks through whatever interface pattern suits their needs, so Noor can choose on the merits for her users. One caution applies to her engineers: SEP-1686 is the historical record of the experimental feature in the `2025-11-25` specification, and the draft specification relocates tasks to the `io.modelcontextprotocol/tasks` extension.